A bicycle shop owner is about to link his web shop to Claude through an add-on. He has two practical questions: whose login will the requests use, and can he look back later at which tools were called?

If the add-on is AnythingMCP, the Claude marketplace plugin that turns business APIs into tools for Claude, its listing answers both under the phrase "Your credentials stay yours." According to the listing, every call runs with the API keys or OAuth tokens that the user configured, so the requests go out under the credentials the owner set up himself. The listing also states that calls run inside the user's own workspace and come with a per-tool audit log. That log, kept tool by tool, is where he would look back at the calls.